`POST /v1/organizations/telemetry_destinations` is the beta Claude API endpoint that registers an OpenTelemetry destination for an organization. The curl request below points it at the OTLP/HTTP collector `https://gateway.example.com` and covers every workspace. It authenticates with a bearer token from `$ANTHROPIC_API_KEY` and sends `anthropic-version: 2026-10-21`.

```bash
curl https://api.anthropic.com/v1/organizations/telemetry_destinations \
    -H 'Content-Type: application/json' \
    -H 'anthropic-version: 2026-10-21' \
    -H "Authorization: Bearer $ANTHROPIC_API_KEY" \
    -d '{
          "endpoint_url": "https://gateway.example.com",
          "workspaces": {
            "type": "all"
          }
        }'
```